Noor is building an admin dashboard that records each network rule her team adds for Claude's sessions, with edit and delete buttons beside it. She needs to know what to store and when to disable those buttons.

Create Bundle Domain, the beta Claude API endpoint that adds a rule to a Claude Tag Bundle, responds with a `BetaClaudeTagBundleDomain` object. Its `type` is `"bundle_domain"`. It carries the rule's `id`, the owning `bundle_id`, the `action` (allow or block), and the `match` describing the covered requests. Two date-time strings, `created_at` and `updated_at`, give the time of creation and of the last change.

The boolean `read_only` answers her second question. A value of true means that this API can neither update nor delete the Bundle Domain, so Noor's dashboard should grey out both buttons for such a rule.